**Q: I read that having Claude consult a second model for advice gives better results for less money. Did that hold up?**

It did not in Anthropic's tests. That pattern is the advisor strategy on Claude Platform, in which the working model calls a second, advisor model. On a coding benchmark it cost about 2.1 times as much as the model working alone and added about 1.4 extra calls per attempt.

The quality results were weak too. Coding showed a small gain that may be chance, and chart reading got worse.

If you evaluate the advisor tool yourself, count its cost properly. Some tokens appear only in `usage.iterations` and not in the top-level totals, so sum over that field and price `advisor_message` entries at the advisor model's rates.